Reversia, a Claude-based translation platform for Shopify merchants, charges a flat monthly subscription and does not bill by the word. The company estimates that this runs 70–80% less than traditional per-word translation pricing for a typical store. The percentage is Reversia's own estimate, as reported in Anthropic's case study of the company.